**Memo to a new teammate: how our PHP app labels and tracks Claude Managed Agents vaults**

Welcome aboard. Our app runs Claude Managed Agents sessions (a beta feature, under `$client->beta` in PHP SDK 1.0.0+) for many users, and each user's MCP server tokens sit in a vault rather than in the agent definition. A vault is a container of credentials that a session can be given.

We make the vault when a user first connects a service:

```php
$vault = $client->beta->vaults->create(
    displayName: 'Alice',
    metadata: ['external_user_id' => 'usr_abc123'],
);
echo $vault->id . "\n"; // "vlt_01ABC..."
```

Three identifiers are in play. `displayName` is for people to read. The `metadata` array carries our own user key, which ties the vault to a row in our users table. The returned `id`, with its `vlt_` prefix, is what later API calls need, so we save it on that row.

Next comes `$client->beta->vaults->credentials->create`, called with `vaultID: $vault->id`. A credential has its own `displayName`, separate from the vault's. We name the service in it, so the vault is `'Alice'` and the Slack credential inside is `"Alice's Slack"`.

Starting work for Alice means passing `vaultIDs: [$vault->id]` to `$client->beta->sessions->create`, together with the agent ID we stored at setup time. Please do not call `agents->create` in the request path.

When a user leaves, we look up the saved vault ID and archive the vault. The ID is the only argument, and it is positional:

```php
$client->beta->vaults->archive($vault->id);
```